Kenji, a product designer who speaks Japanese while his colleague works mostly in English, was planning their early afternoon at the Code with Claude event and wanted one talk that both of them could follow.

The schedule offered a fit. "Same model, three different worlds: Japan, India, Australia" was listed on the Builder stage from 13:15 to 13:45 and was described as a bilingual conversation in Japanese and English, moderated by Anthropic's Head of Community. The other talk in the same half hour, "The last mile is the spec" on the Founder stage with Hitoshi Tsuyuki and Sumiki Hori of Tsukumo Labs Inc., was marked as presented in Japanese. Lunch was scheduled from 11:45 to 13:30, so the pair would need to finish eating a little early to catch the 13:15 start.